A pull request whose base changes needs its approval count worked out again, and the pull request review crew from anthropics/claude-quickstarts (`pr-review-crew`) holds its check until that is done: a full review of the pull request plus a count of people for the new base, which cannot drop below any earlier count. A typical case is a stacked pull request moving to the default branch once the one beneath it merges; this move is called a retarget. Stacked pull requests that the crew opened itself are not reviewed unless their target is the default branch.